A `hooks module ... loaded` line in the Claude Code debug log confirms that a mod loaded. It gives the mod's name and then lists the events the mod handles:

```text
hooks module first-mod@inline loaded (worker, environment 2, tier user); events: session.start,tool.call,command.run,ui.render
```

In this example the mod is `first-mod`, and it handles four events: `session.start`, `tool.call`, `command.run` and `ui.render`.